**Why Qualified Health selected Claude**

Qualified Health chose Claude after a structured evaluation of multiple models and built its platform with Claude Sonnet 4.5. Anthropic's case study gives three grounds: accurate extraction of clinical information, minimized hallucinations, and outputs fully traceable to source data. Founder Justin Norden said the company needs models that consistently identify the right clinical signals, avoid introducing errors, and make every output fully referenceable to source data. "In our evaluations for this work, Claude demonstrated the strongest performance across those dimensions," he said.